**Research preview chart 2 and the current MCP tunnel release: what each one contains**

An MCP tunnel in Claude Enterprise runs as a tunnel stack that an organization installs on its own infrastructure. The parts of that stack changed between the research preview and the current release, and the image names show the change clearly.

In the research preview, the Helm chart at version 2 carries the name `mcp-tunnel`. Its proxy comes from an image called `mcp-proxy`. No separate image for a tunnel client exists in chart 2.

The current release ships two images. One is `tunnel-gateway`, which is the proxy. The other is `tunnel-client`. Anthropic's release workflow signs both of them together with the Helm chart.

| | Research preview, Helm chart 2 | Current release |
| --- | --- | --- |
| Proxy image | `mcp-proxy` | `tunnel-gateway` |
| Tunnel client image | None | `tunnel-client` |

The string `mcp-tunnel` needs some care. It is the name of chart 2, and it is also the default name that Helm commands use for an install when upgrading a current tunnel. Seeing `mcp-tunnel` in a cluster therefore says little about the version. The proxy image says more: `mcp-proxy` belongs to the research preview's chart 2, while `tunnel-gateway` belongs to the current release.

In claude.ai, a tunnel that runs Helm chart 2 or earlier shows the banner "This is a beta tunnel" on its page under **Organization settings > Tunnels**. Such a tunnel keeps working, but it can't be upgraded in place and has to be replaced with a new tunnel.